# Worked example: one Claude Code plugin that relies on another

A team publishes two Claude Code plugins in the same marketplace, the catalog file `.claude-plugin/marketplace.json` in its repository. `release-notes` works only when `deploy-helper` is enabled.

**Declaring the need.** The author of `release-notes` lists the other plugin in the `dependencies` array of `plugin.json`, starting with a bare name:

```json
{
  "name": "release-notes",
  "version": "1.0.0",
  "dependencies": ["deploy-helper"]
}
```

A teammate then installs it from the shell:

```bash
claude plugin install release-notes@your-marketplace
```

Claude Code installs `release-notes`, and also installs and enables `deploy-helper`.

**Tightening the requirement.** Later, `release-notes` needs only certain versions of `deploy-helper`. An entry in `dependencies` may be an object with a semver `version` range instead of a bare name, so the author switches to that form.

**What the range asks of the other author.** Version ranges on a dependency resolve against git tags, so the maintainer of `deploy-helper` now needs to tag its releases. With `version` at `1.4.0` in its `plugin.json`, the maintainer runs this in the shell from the `deploy-helper` directory:

```bash
claude plugin tag
```

Tag names follow `{name}--v{version}`, which gives `deploy-helper--v1.4.0`. Running it as `claude plugin tag --push` also sends the tag to `origin`.